**The `tool_result` restriction on running and repeated results**

A `tool_result` block in the Claude Messages API has two async abilities: setting `status: "running"` and following an earlier result of the same call. Both are reserved for calls to a custom tool that the request itself defines. With any other tool, the request fails with a 400 error like this one:

```text
messages.2.content.0: a `tool_result` can set `status: "running"`, or follow an earlier result of the same call, only when the call's tool is a custom tool that the request defines.
```